Mei has just taken over as operations lead at an architecture firm. She inherited a Claude Enterprise tenant and has no idea which teams her predecessor set up. She also found one ID scribbled in a handover note and wants to see what it refers to.

Two read calls among the Claude API's beta RBAC Groups endpoints answer her questions. To see every RBAC Group in the Claude Enterprise tenant, she sends:

```
GET /v1/organizations/rbac_groups
```

To look up the single group from the note, she puts its ID in the path:

```
GET /v1/organizations/rbac_groups/{rbac_group_id}
```

The first call lists the groups, and the second retrieves one by ID. If the ID in the note is not one of her organization's groups, the Claude API error `rbac_group_not_found` applies, with HTTP status 404.